To tell it apart from other containers on a shared host, a community radio station gave its playlist-research agent's stack the name `radio-agents`. The stack is self-hosted Claude Managed Agents on Docker Compose, and a volunteer has opened a fresh terminal to roll it back to the previous release.

A stack with a custom Compose project name needs that name exported as `COMPOSE_PROJECT_NAME` in the terminal where Compose commands run:

```bash
export COMPOSE_PROJECT_NAME=radio-agents
```

The volunteer does this before `docker compose stop sandbox` and `docker compose down` in the new release's directory, and before `docker compose up --build -d` in the old one. The step applies only to stacks with a custom name. The same terminal setup also includes unsetting `ANTHROPIC_BASE_URL`, `ANTHROPIC_API_KEY` and `ANTHROPIC_AUTH_TOKEN`, and listing every Compose file in `COMPOSE_FILE` if the stack uses extra ones.